**What 50 eval cases cost in August 2026**

On Claude Opus 5, running all 50 cases of an example eval once cost $0.3432 with standard requests, a figure that fell to $0.1716 when the requests were batched. Claude Sonnet 5 went from $0.1301 to $0.0650, and Claude Haiku 4.5 from $0.0468 to $0.0234. These amounts reflect August 2026 pricing and come from Claude Academy's demo about Meridian, a fictional engineering consultancy. The lower number in each pair is the Batch API price.